A ticket in a survey-analysis startup's backlog reads: "Backfill all 300 customer profiles with the latest list ID." The author learned that the version those customers were checked against has been retired, and fears their recorded status is now void.

The ticket can be closed. On the Claude API, a platform marks an end customer as eligible for zero data retention (ZDR) by setting `efs_edc_20261119` in the user profile's `policy_attestations`, with the `platform-efs-attestation-2026-11-05` beta. A list-based mark names the `elst_` ID of the eligibility list version that was matched. When Anthropic publishes a new version or retires an old one, marks already made stay as they are, and there is no need to send them again.

Versions matter for new work. The startup uses the newest file for customers it hasn't marked yet, since marking with a retired ID returns a `400` error.